A domain administrator at a manufacturing company already controls Windows settings through Group Policy. She wants Claude Code's company rules handled the same way, stored in the registry, and she needs to know the exact location to inspect afterward.

Two files in the anthropics/claude-code repository's `examples/mdm` directory work together for this: `windows/ClaudeCode.admx` and `en-US/ClaudeCode.adml`. They are used with Group Policy or with Intune's **Import ADMX** feature. They write the managed settings to this registry value:

```
HKLM\SOFTWARE\Policies\ClaudeCode\Settings
```

The value is a REG_SZ, a registry string, containing single-line JSON. On a test machine she can run `/status` in Claude Code and look for `Enterprise managed settings (HKLM)` under **Setting sources**. Both files are community-maintained templates that may be unsupported or incorrect, so she verifies them herself.